Renske runs IT for a furniture manufacturer that is adopting Claude Enterprise. Her director asks how, six months from now, anyone could show which members touched a particular customer account, or what Claude wrote in a sensitive conversation. Her plan so far is to ask people what they remember.

Claude Enterprise answers such questions through visibility, which has three pieces. The Compliance API holds conversation content plus audit log events. OpenTelemetry export shows how the Claude surfaces are running. Retention determines how long content is kept before it is deleted. Together they let Renske reply with evidence: who touched the account, what Claude produced, and how long that conversation stays available. Those answers can only come from records her organization was already keeping, so she plans all three pieces as part of the rollout.